Product Legal is a Claude plugin that Anthropic calls "the connective tissue between a Product Review Doc and a launch." It reviews launches against the user's framework and checks marketing claims for substantiation. It also triages "can we do this?" questions and learns what actually blocks a launch at the user's company. Product Legal appears among the practice-area plugins in Anthropic's Claude for the legal industry guide.